A developer inspecting an OpenTelemetry trace from Claude Platform sees named units linked in a hierarchy, where one unit can be the parent and another its child. Details are attached to these units as attributes. The units are called spans, and knowing their names, relationships and attributes is how the developer makes sense of the trace.